**La Growth Machine in the Claude Marketplace**

La Growth Machine, abbreviated LGM, is a multichannel sales outreach platform. Its listing in the Claude marketplace offers an extension that links the platform to Claude, so that campaigns, leads, audiences and conversations can be managed directly from AI. The listing's summary line reads: "Connect La Growth Machine to Claude — manage campaigns, leads, audiences and conversations directly from AI."

Once connected, Claude has direct access to the user's LGM data. The listing names five activities that this access supports: listing campaigns, analyzing performance, exploring leads, reading conversations and saving AI-generated preferences.

Setup, by the listing's account, involves no coding. A user installs the extension, enters a La Growth Machine API key, and begins asking Claude questions about their outreach.

The extension does its work through tools, which are named operations that Claude can call. Three of them concern campaigns:

- `list_campaigns`
- `get_campaign_stats`
- `get_campaign_messages`

Their names line up with the activities described above. `list_campaigns` corresponds to listing campaigns, and `get_campaign_stats` fits the task of analyzing performance, while `get_campaign_messages` points by its name to the messages that belong to a campaign. These three are part of a set of 22 tools in the La Growth Machine extension, whose other members cover audiences, leads, conversations, messaging, identities and members.